Technical writer Beatriz is adding a sample script and a few tests to the Anthropic SDK for Python. The automated checks passed, and she asks whether style can still come up in review.

It can. The repository's own rules in `REVIEW.md` of anthropics/anthropic-sdk-python report as Important a `*Param(...)` constructor in a Markdown doc or in `examples/`, where request params are dict literals. The README's example has that shape:

```python
message = client.messages.create(
    max_tokens=1024,
    messages=[
        {
            "role": "user",
            "content": "Hello, Claude",
        }
    ],
    model="claude-opus-5-6",
)
```

Reviewers also report code that `./scripts/format` would change, such as missing blank lines between tests. CI does not check formatting, so passing checks say nothing about it. Beatriz writes her params as dicts and runs `./scripts/format` before requesting review.